The ads for a gym's January offer promise flexibility, the emails stress community, and the landing page talks about results. Rafael, who manages the gym's marketing, knows how it happened: he asked Claude for the blog post on Monday, the emails on Wednesday and the ads on Friday, explaining the campaign a little differently each time.

The remedy in Claude Cowork is to ask for every piece in one prompt. When all the assets are listed together, each piece pulls from the same brief and the message stays consistent. With the brief in his working folder, the folder Claude reads from and writes to, Rafael opens his request this way:

```
Draft the content set for this campaign: a blog post, landing page copy, a three-email sequence, and ad copy in three lengths.
```